**Productivity plugin for Claude Cowork**

The Productivity plugin adds a set of skills to Claude Cowork for inbox sweeps, daily rundowns, meeting prep and decision logs. Two of the skills it ships with are `/start`, which writes a start-of-day briefing, and `/update`, which logs how the day went. Both come already structured to read the user's calendar and channels and to rank what matters, so they work as a starting point for a daily routine.